After a week away, a warehouse operations analyst returns to a skill he had been refining through several rounds. He cannot remember when he started or which round came out ahead.

The skill-creator plugin in Anthropic's anthropics/claude-plugins-official repository keeps that record in `history.json`, which tracks a skill's version progression in Improve mode. The file is located at the workspace root. It has four top-level fields. `started_at` is an ISO timestamp of when improvement started, such as `"2026-01-15T10:30:00Z"` in the schema's example. `skill_name` is the name of the skill being improved, `"pdf"` in that example. `current_best` holds the version identifier of the best performer, there `"v2"`. `iterations` is the array of versions. The analyst reads `started_at` for his first question and `current_best` for his second.